Auto-detection for synchronized output in Claude Code misses some terminals, Emacs `eat` being one of them. Users of such a terminal have had a manual override since release 2.1.129, which turns synchronized output on even though detection did not. The override is an environment variable, written as `CLAUDE_CODE_FORCE_SYNC_OUTPUT=1`.